A managing editor at a financial blog spends her evenings checking drafts by hand. Does each one cite its sources? Are the paragraphs well built? Does the reader get the answer early, or on the third screen? She wonders whether a content platform can apply such standards to every article.

AirOps, a startup that helps marketing teams create content for AI search, does so as a rule. Before any piece publishes, AirOps scores it against dozens of checks. Examples include paragraph structure, source citations, and whether the core answer appears in the first 150 words. This practice shaped what AirOps needed from a model. One capability was not enough: the model had to generate content that met these standards and also evaluate content against them before publication. On the AirOps platform, Claude performs both jobs.